**Skipping an attempt that is likely to fail**

After a safety classifier declines a request and a fallback model takes over, the next turn of the same conversation may well be declined again on the first model. The Claude Messages API can leave that attempt out and go right to the fallback model, for a window of about 1 hour. This shortcut is called sticky routing, and it is part of server-side fallback, the beta feature that retries refused requests on another model within one call.